# Quick reference card: Ruby SDK tool runner controls

The Ruby SDK's tool runner (beta) loops between Claude and your tools on the Claude API. It can also be driven one step at a time. `GetWeather` below is a tool class you define.

```ruby
runner = client.beta.messages.tool_runner(
  model: Anthropic::Model::CLAUDE_OPUS_5_6,
  max_tokens: 1024,
  max_iterations: 10,
  tools: [GetWeather.new],
  messages: [{role: "user", content: "What's the weather in San Francisco?"}]
)

message = runner.next_message
runner.feed_messages({role: "user", content: "Also check Boston."})
runner.params.update(max_tokens: 2048)
runner.run_until_finished
```

| Goal | Call | Remember |
|---|---|---|
| Advance one turn | `next_message` | The assistant message and tool result are already in `runner.params[:messages]` when it returns. |
| Inject a follow-up | `feed_messages` | Pass messages as a splat, never as an array. |
| Change a parameter | `runner.params.update(...)` | The change is made in place. |
| Finish the run | `run_until_finished` | It completes the loop. |
| Shorten the history | `compact_before_next_turn` | The runner compacts before its next turn. The call needs a beta header. |

**Taking over history.** Assigning a new value to `runner.params[:messages]` takes over the message history only inside an `each_message` or `each_streaming` block. Calling `feed_messages` inside such a block takes over too, while calling it between `next_message` steps, as above, does not.

**How this fits the general rules.** A tool runner lets you change the output token limit during the loop, which is what the `max_tokens: 2048` line does. Appending messages, retrying a turn, and editing a tool result before it is first sent depend on the SDK. Compaction is the way to reduce a history that has grown long.

**One conflict.** On-demand compaction is unavailable while the runner's `context_management` holds a `compact_20260112` entry, which configures compaction at a token threshold. Pick one kind per runner.